`compileall` and a type checker together verify a 0.x to 1.x upgrade of the `anthropic` Python SDK. The first must pass over the upgraded files, written here as `<scope>`:

```bash
python -m compileall -q <scope>
```

The second, such as `pyright` or `mypy`, should be run if the project has one configured. It is effective because, on 1.x, nearly every call site the upgrade missed appears as a type error.